In a response from the Compliance API's Security posture results endpoint, every listed control (one recommended setting or practice, such as single sign-on) appears with an `id`, a `display_name` and a `rating`. The first two identify the control, and `rating` is its result: `passed`, `failed`, `not_attested` or `descriptive`. Some controls and some attestations are omitted from the response, so it does not always match the Security posture page in claude.ai or the Activity Feed.